**Q: I'm new to Zoom OAuth. Starting a fresh app, I assume I should go with classic scopes since "classic" sounds like the standard option. Right?**

No, it's the other way around. Scopes are the permissions an OAuth app asks for, and the zoom-oauth skill in the Zoom plugin describes two types. Classic scopes are the legacy ones, organized into user, admin and master levels, and they are for apps that were created previously. Granular scopes are the new, fine-grained type, and they are the ones intended for new apps like yours. Granular scopes also support being marked optional, which lets each user choose whether to grant them.